The night before a lab deadline, a neuroscience PhD student is asked to change one axis label and one color in a plot, without touching anything else. Her advisor may want the earlier look back, and the write-up of how the plot was produced is still blank.

Claude Science covers both jobs in the stage that Anthropic's product guide calls "Polish and publish." For the plot, it supports what the guide terms surgical figure iteration: she describes the narrow change in plain language, and every version is saved, so the earlier one is kept.

For the write-up, Claude Science drafts the methods section from the artifact's provenance bundle, the record of where that output came from. The guide's aim for this stage is figures with provenance and methods sections that match the code.